**How to stream a thinking summary and then the answer with the Claude API**

A chat interface built on the Claude API can display a summary of Claude's thinking as it arrives and follow it with the answer. Thinking is the reasoning that Claude does before it responds, and these steps put it on screen.

1. **Ask for summaries explicitly.** In the request's `thinking` field, set `display` to `"summarized"`. Display defaults are set per model, and many models use `"omitted"`, which yields thinking blocks with a signature but no text to show.

2. **Route content by block type.** Send text from `thinking` blocks to the reasoning panel and text from `text` blocks to the answer panel. A response that includes thinking begins with a `thinking` block, so `content[0]` has no `text` field. Responses can also carry a second kind of block, `redacted_thinking`, which your code needs to keep.

3. **Plan for late summaries.** On Claude Opus 5.6 and Claude Sonnet 5.6, each summary arrives after the reasoning ends, and no request setting changes that. Keep the stream open, and reset your client's or proxy's timer on every event or raise its timeout. These two models can also return an empty block under `"summarized"`.

4. **Keep the signature.** Build the final message with the SDK's helper so the `signature_delta` event is retained. A signature that is cut short, changed or empty produces an `Invalid signature` style 400 error when the block is sent back.

5. **Store the whole assistant turn.** The next request includes it unchanged, thinking blocks and signatures included. An empty block with a signature is valid and goes back like any other.